Posting one URL in Slack, email or a wiki is how an Admin or higher role can recruit teammates to a Claude Team or Enterprise organization without typing each address. If that URL should stop working, there are two options: regenerate it, which cancels the earlier version, or disable it at any time, which invalidates every existing link right away. This is the invite link, located under Organization settings > Organization and access and unavailable to SSO organizations.